**Q: Which entry points does the Early Reachability Audit in the Claude Security plugin inventory?**

A: Step 1 of this audit, which is stage 2 of the attack-surface-analysis skill in Anthropic's plugin for Claude Code, inventories four kinds: network listeners and their message handlers, IPC (inter-process communication) endpoints, inputs processed automatically on arrival, and, for client or agent software, the paths that run on receipt without victim action. The inventory is not limited to what runs by default. Entry points that exist only under some configuration are included too, for example a listener that an option starts. These entry points are where the audit later begins tracing forward through the code.